The error handler in a veterinary appointment assistant prints "call failed" and discards everything else. When failures from Claude in Amazon Bedrock (`bedrock-mantle`) start showing up, the developer has little to report and is unsure whether to write to Anthropic or to Amazon.

Support for Claude in Amazon Bedrock comes from AWS. The developer should contact AWS Support or the company's AWS account team.

Two items belong in the message: the AWS account ID, and the `request-id` from any failed API responses. Because the current handler throws the response away, the first fix is to record the `request-id` whenever a call fails. The next failures will then supply the values to send to AWS along with the account ID.